Sofia, a data journalist, added a hook to her Claude Code plugin, and nothing happens. The script never seems to start.

For a hook that doesn't execute, the README of the hook-development utility scripts in the plugin-dev toolkit (anthropics/claude-plugins-official) lists three things to check. The first is that the script has a shebang, the opening line that names its interpreter:

```bash
#!/bin/bash
```

The second is that the file is executable, which `chmod +x` sets. The third is that the script's path in `hooks.json`, the plugin's hook configuration file, is correct; the README says to use `${CLAUDE_PLUGIN_ROOT}` in that path.

Two of the toolkit's scripts can help Sofia here. `hook-linter.sh` checks for shebang presence, and `validate-hook-schema.sh` detects hardcoded paths in `hooks.json`.